**Decision guide: is Outliner the right plugin, and which way in applies?**

Three questions settle whether and how to use Outliner, a plugin found in the Claude marketplace. The answers below follow the plugin's own marketplace description.

**1. Does the information live in one of the Apple apps that Outliner covers?**
The plugin names six of them: Mail, Messages, Contacts, Calendar, Reminders and Apple Notes. Someone who wants their own material from any of these available in Claude is looking at the job that Outliner describes for itself.

**2. Is Outliner Pro on the Mac?**
Outliner does its work through Outliner Pro on the user's Mac. That is the path by which notes, reminders, calendar entries, contacts, messages and mail get into Claude.

**3. Where is Claude being used?**
The way in depends on the answer, and there are two possibilities.

| Where the user is working | What to use |
|---|---|
| Claude Code | The `outliner` command |
| Everywhere else | The Outliner connector |

A developer working in Claude Code who wants their Reminders at hand would use the `outliner` command. If that developer later turns to Claude somewhere outside Claude Code and wants their Calendar or Mail, the Outliner connector is the route instead. In both cases the Apple content arrives through Outliner Pro on the Mac.